**Q: I'm turning the Claude Cookbook's LlamaIndex router notebook into a regular Python script. I assume the `nest_asyncio` lines are required for async queries to Claude, so I have to keep them, right?**

No, those lines are only necessary in a Jupyter notebook. The Claude Cookbook RouterQueryEngine notebook (March 1, 2024) includes this near the top:

```python
import nest_asyncio
nest_asyncio.apply()
```

The reason is specific to Jupyter. It already runs an event loop behind the scenes, so starting another loop to make async queries produces nested event loops, and nesting is normally not allowed. Calling `nest_asyncio.apply()` permits it for convenience. Keep the two lines while you work in Jupyter, and leave them out of your standalone script.